For three weeks, a head of customer success has put off setting Claude up for her team's work. She believes she must first write a complete specification covering every tool and exception.

Building a Claude plugin doesn't require that document. A plugin is a group of files that teaches Claude a specific job, and even one sentence is enough to start one. After selecting **Customize > Plugins > Add > Create with Claude**, she can type something as short as this:

```
I need a plugin for our customer success team
```

Claude follows up with questions about her workflow, her tools, her standards and how she handles edge cases, so the details come out in conversation. When Claude finishes, she selects **Save plugin** on the file card to add it to her account. Plugins are available on all paid plans.